Eval datasets used in real-world prompt evaluations for Claude vary widely in size: a dataset might hold tens, hundreds, or even thousands of records, each one a sample input for the prompt being tested. Two ways of building such a dataset are available. A developer can assemble the records by hand, or can use Claude to generate them. The three-question dataset in Claude Academy's Building with the Claude API course is a small teaching example.